Several Claude Enterprise organizations can be linked under one parent organization, which is the normal arrangement for an organization to belong to. Creating an Enterprise Admin API key in one of them generally gives its scopes effect in that organization alone. The keys able to reach further are those holding Compliance API scopes, the group scopes `read:rbac_groups` and `write:rbac_groups`, or the audit scope `read:org_audit`.